For bringing real-time social metrics, sentiment analysis, trending topics, and market data into an AI workflow, the Claude marketplace lists a plugin that claims to stream all four. Its listing says the data goes "directly into your AI workflows." That plugin is LunarCrush, found on claude.com.